Marta is building a code-review bot on the TypeScript Agent SDK (`@anthropic-ai/claude-agent-sdk`). She wants to log the session ID and the model when a session initializes, so she matches every message whose `type` is `"system"`. Her log line also fires when the conversation is compacted, because that message has `type: "system"` too, with `subtype: "compact_boundary"`.

The message she wants is `SDKSystemMessage`, the system initialization message. Two fields identify it together: `type` is `"system"` and `subtype` is `"init"`. Checking both separates it from other system messages:

```typescript
import { query } from "@anthropic-ai/claude-agent-sdk";

for await (const message of query({ prompt: "Hello" })) {
  if (message.type === "system" && message.subtype === "init") {
    console.log(message.session_id, message.model);
  }
}
```

Inside that branch, Marta can also read the message's other initialization fields, such as `cwd` and `tools`.